A data analyst named Hana has a list of tasks and one instruction she wants in front of each. She has been copying every task under the instruction by hand before sending it to Claude.

The `run_prompt` function from the evaluation pipeline in the Claude Academy course "Claude with Amazon Bedrock" does this merge in Python. It takes a test case, a dictionary whose `task` key holds the task text, places that text in the prompt template, and returns Claude's output:

```python
def run_prompt(test_case):
    prompt = f"""
Please solve the following task:

{test_case["task"]}
"""
    messages = []
    add_user_message(messages, prompt)
    output = chat(messages)
    return output
```

`add_user_message` and `chat` are the course's own helper functions, so Hana needs them defined first. One adds the prompt to the message list, and the other sends the list to Claude. This template has no formatting instructions, so the replies will likely be more verbose than she needs.